**A `user` message in a remote transcript reads like Claude wrote it, and it has no `delivery` object. Is the role wrong?**

Probably not. A `user` role in a Compliance API remote session transcript doesn't guarantee a human author, even with no `delivery` object (the field that, in Claude Tag, describes how a message arrived outside a person's turn). Two cases can appear as `user` messages: a post that an app made through a person's Slack account, and Claude's answer from that person's own session. The second matches what you describe.

For Claude Enterprise teams processing these transcripts, a missing `delivery` object is not evidence that a person typed the message, so don't attribute authorship on that basis alone.